`session`, `data`, and `next_page` are the three top-level fields in a response from the Compliance API's remote session messages endpoint, `GET /v1/compliance/apps/sessions/remote/{session_id}/messages` (Claude Enterprise only). `data` is the paginated array of messages, and `next_page` drives pagination. `session` is an envelope describing the session itself, with the fields `id`, `organization_uuid`, `user`, `agent_id`, `started_by_user`, `status`, `created_at`, `updated_at`, `product_surface`, `claude_project_id`, `scheduled_task_id`, and `tags`.